The schedules endpoints of Zoom Scheduler have granular OAuth scopes whose resource name repeats the operation, so `delete` appears twice in the deletion scope. The Zoom plugin's scopes reference lists five such scopes, each also available with an `:admin` suffix:

```
List schedules    scheduler:read:list_schedule
Get schedules     scheduler:read:get_schedule
Insert schedules  scheduler:write:insert_schedule
Patch schedules   scheduler:update:patch_schedule
Delete schedules  scheduler:delete:delete_schedule
```